**Q: Changed a request field mid-Thread, now `thread_fingerprint_mismatch`. Fix?**

Some fields must stay the same across all the turns of a Thread in the Claude Messages API. When one of them differs from the value stored with the Thread, the request fails with HTTP status 400 and `thread_fingerprint_mismatch`. Read the error message first, because it names each field that differs.

What comes next depends on whether the change was intended. If it was accidental, send the stored values again. If you really want the new values, replay the full conversation with the following setting, which is how those fields get changed:

```
thread: {"type": "create"}
```